**Q: Unified HIPAA configuration applied on Claude Enterprise. Does that switch on cloud sessions and Remote Control?**

It doesn't. Applying the unified HIPAA configuration turns on no cloud feature. Your Business Associate Agreement (BAA) with Anthropic covers four cloud features only when two conditions both hold: the configuration has been applied, and an Owner has the feature turned on. Those features are unified Claude (the experience that combines chat and Cowork), Claude Code cloud sessions such as Claude Code on the web, scheduled tasks that run in the cloud, and Remote Control. If Remote Control was off when the Primary Owner applied the configuration, for instance, it is still off and needs an Owner to turn it on.